**MessageDisplay hooks in Claude Code have no decision control**

MessageDisplay, the Claude Code hook event that runs as assistant text is rendered, gives its handlers no power over the message itself. They can't block it, alter what the transcript stores, or change what is sent to Claude. From a handler's JSON output, Claude Code acts on `displayContent`, the replacement text for the screen, and it discards both `systemMessage` and `continue`.